`group_by=["claude_project_id", "tags.claude_project[cost_code]"]` asks the Usage and Cost Analytics API for cost per claude.ai project and per value of the project tag `cost_code` (beta, Claude Enterprise only). With an Analytics API key in the `ANTHROPIC_API_KEY` environment variable, this Python SDK call covers November 2026:

```python
import anthropic

client = anthropic.Anthropic()

rows = client.beta.organization.analytics.cost.list(
    starting_at="2026-11-01T00:00:00Z",
    ending_at="2026-12-01T00:00:00Z",
    group_by=["claude_project_id", "tags.claude_project[cost_code]"],
    limit=1000,
)
```

Substitute your own tag key for `cost_code`, leave `claude_project` unchanged, and change both dates for another month.